Enterprise Frontier Safeguards (EFS) on Claude Platform changes who reviews safety findings for a workspace. Turning EFS on switches off Anthropic Human Review, the process in which an Anthropic team reviews what safety monitoring finds. The switch happens whether EFS is selected for a brand-new workspace or turned on for one that already exists, so a company offering EFS to its customers should expect Human Review to be off in either case.